# How to count tokens on the Claude API with the Python SDK

Counting tokens before a request tells you how large a prompt is, which helps with managing rate limits and costs, routing between models, and fitting a prompt to a target length. On the Claude API, every model supports token counting through the Messages API.

## Step 1: Call the counting method

The Anthropic Python SDK method `client.messages.count_tokens` corresponds to the endpoint `/v1/messages/count_tokens`. Pass the model and the messages that you intend to send.

```python
import anthropic

client = anthropic.Anthropic()

response = client.messages.count_tokens(
    model="claude-opus-5-6",
    messages=[
        {"role": "user", "content": "Can you write a formal proof?"}
    ],
)

print(response.json())
```

## Step 2: Read the result

The response reports the total as `input_tokens`. Treat that number as an estimate, since the count when the message is actually created can differ by a small amount. The endpoint counts under the tokenizer of the `model` you pass, so name the model that will handle the real request.

## Step 3: Know the boundaries

This call is part of the Messages API. Managed Agents has no token counting.

For data handling, `/v1/messages/count_tokens` is the endpoint that the feature's eligibility covers. Token counting qualifies for zero data retention (ZDR), although restrictions apply to the group of models called Covered Models. It is eligible for HIPAA readiness as well.